**Q: All I want is the MP4 and transcript that Zoom hosts once a meeting is over. How do I get those?**

A: Use the cloud-recording path. For Zoom-hosted MP4, M4A or transcript assets retrieved after a meeting ends, the Meeting SDK Bot (Linux) guide in the Zoom plugin (partner-built for Claude, in anthropics/knowledge-work-plugins) combines three pieces: meeting or account cloud recording settings, the `recording.completed` webhook and the recordings download API. The skills involved are `zoom-rest-api` and `zoom-webhooks`. The guide sketches it as follows:

```text
Optional post-meeting cloud path
  -> zoom-webhooks recording.completed
  -> zoom-rest-api recordings download
```

Raw recording through the Meeting SDK is the other mode, meant for bots that must process or persist media themselves.